**`maxThinkingTokens` (TypeScript Agent SDK, deprecated)**

`maxThinkingTokens` is a deprecated property of the `Options` object for `query()` in the TypeScript Agent SDK. It is a `number` with a default of `undefined`, and its purpose was to set the maximum tokens for the thinking process. The designated replacement is the `thinking` option, so new TypeScript code should configure `thinking` and not `maxThinkingTokens`.